The 30-day data retention setting for a Claude Console Workspace changes how that Workspace's data is handled in a zero data retention organization on the Claude API. After it is turned on, Inputs, Outputs, and other data from the Workspace are retained for 30 days by default. Anthropic may access that data for safety and security purposes.